To make a line on a slide appear dashed, the Pitch Agent plugin's pitch-deck skill (anthropics/financial-services repository) edits the line properties of an existing shape. Its PowerPoint XML reference says to build shapes with python-pptx, never from scratch in XML, and to reserve direct XML for targeted changes. On a shape with `<a:prstGeom prst="line">`, the change goes inside `<a:ln>`, directly after the fill:

```xml
<a:ln w="12700">
  <a:solidFill>
    <a:srgbClr val="E67E22"/>
  </a:solidFill>
  <a:prstDash val="dash"/>  <!-- Dashed style -->
</a:ln>
```

Direct XML editing can corrupt a file, so the reference says always to work on a backup copy. The element responsible for the dashes is `<a:prstDash val="dash"/>`.